How long does one kind of Claude API request take, measured apart from the app that normally sends it? The claude-api skill includes a script for that question, so the application does not have to run. Its scope is a single request shape, whereas the wait that matters for an agent is the whole task, including every call and everything between calls. The script is called the probe, and its path is `shared/latency-optimization/latency_probe.py`.